**Q:** `Couldn't load settings from Cloud gateway <address>`, then Claude Code exits. Claude for Government device. Who fixes this, us or Anthropic?

**A:** That depends on the rest of the message. This exit, at start or right after sign-in, likely means Claude Code either could not reach the Claude for Government gateway or could not apply the settings the gateway sent, and the remaining text says which. When it tells you to check the network connection, confirm that the device reaches the gateway over HTTPS on port 443, then have the user start Claude Code again. When it says something else, or the error persists, contact your Anthropic representative. Claude Code is in early access in Claude for Government.